Suppose the page for an MCP tunnel in Claude Enterprise lists a **Connect tokens** section, with no **Beta token** and no **Beta** badge anywhere on it. That combination, seen in claude.ai under **Organization settings > Tunnels**, tells an administrator that the standard upgrade to a new release is the right procedure. The starting point it identifies is a tunnel on release 3.0.0 or later.